The Code execution and file creation toggle in Settings > Capabilities turns on Claude's ability to generate files on the web or in Claude Desktop for users on the Free, Pro, Max and Ultra plans. In the updated Settings layout, the same toggle is called Create and edit files. A second toggle, Allow network egress, gives Claude access to external data sources when it is switched on.